**Q: Can we skip the custom authorization server and federate to the Claude API with Okta's org-level one? Less to set up.**

No. The Okta org authorization server is not usable for Workload Identity Federation (WIF) with the Claude API. Okta does not publish signing keys for tokens that server issues directly, so external parties cannot validate them.

The federation issuer you register with Anthropic needs an `issuer_url` containing the custom server path `/oauth2/<auth-server-id>`:

```json
{
  "name": "okta-prod",
  "issuer_url": "https://acme.okta.com/oauth2/aus1a2b3c4d5e6f7g8h9",
  "jwks": { "type": "discovery" }
}
```

You may not have to create a new server, though. Okta's built-in `default` server counts as a custom authorization server, and its path is `/oauth2/default`. Custom authorization servers do require API Access Management to be enabled in your Okta organization.